GitHub's UI does not let authors approve their own pull requests, even when an AI agent pushed the commits on their behalf. Commenting `/approve <sha>`, with 12–40 hex characters of the current head commit, gives such an author a way to vouch for that work. It earns one approval only, and the others have to come from different reviewers who have write access. An author on a fork PR who lacks write access to the base repository cannot count themselves. This comment route, alongside the ordinary Approve review, is part of Agent Approval Check in anthropics/claude-code-action.